**Q: Do I have to teach Claude Cowork how to compare two versions of a supplier contract, or does something already do that?**

Something already does. The Operations plugin for Claude Cowork ships with a skill called `/vendor-review`. It evaluates a vendor through a cost analysis, a risk assessment and a recommendation. For renewals, it comes already structured to diff two contract versions into a redline table, which lays out what changed between them. It also turns your usage data and comparables (quotes to weigh against the vendor's offer) into leverage for the negotiation. If your admin manages plugins and Operations isn't available yet, you can ask Cowork for the redline table and negotiation brief in a plain prompt instead.